**HIPAA status of the code execution tool**

*Code execution is marked stable and needs no beta header now. Does that make it HIPAA eligible?*

It doesn't. The HIPAA status of Claude's code execution tool is "Not eligible", and it applies to Messages API calls, that is, `/v1/messages` with the `code_execution` tool. Being stable describes the feature's release state and is a separate matter from data handling.

The tool, which lets Claude run Bash commands and handle files in a sandboxed container, is also not eligible for zero data retention. Data in the container, including uploaded files, execution artifacts and outputs, is retained for up to 30 days.